A startup sells a tool that sends property managers a weekly maintenance summary. The plan is one recurring agent job per customer, all under the startup's own organization. There are 600 customers now, and sales expects 1,500 by next year.

Scheduled deployments in Claude Managed Agents (beta) suit the job, since each one lets an agent start sessions autonomously on a cron schedule. The number to plan around is the limit: a maximum of 1,000 scheduled deployments is supported for each organization. The limit is counted across the organization, so other teams' scheduled deployments in it share the same 1,000.

At one deployment per customer, 600 fits and 1,500 does not. An organization that needs more should contact Anthropic support, and the startup can do so before its customer count approaches 1,000.